An agent can repeat to a user any real id that appears as an example in one of its tool definitions. For that reason, a tool's description and its inputs should explain the format an id takes and leave out real values. Anthropic's single-agent-loop-kit, a GitHub starter kit for building one agent loop with skills and tools, puts this caution into the tool spec template that builders fill in, `skill/templates/tool_spec.md`.